**Q: Why did Vibecode go for phones instead of building yet another desktop coding tool?**

The choice follows from Vibecode's mission, which is to democratize mobile app development by meeting users where they already are. Traditional development costs made custom software unrealistic for many small business owners, creators, and entrepreneurs, and those are the people the company wants to serve. Its founders explained the reasoning in Anthropic's case study. Co-founder Riley Brown, speaking about small and medium business (SMB) owners, said: "Most SMB owners run their business on their phone. It's most convenient for them to build apps on their phone." CEO and co-founder Ansh Nanda added: "For humans, 80% of their attention is on mobile. Building for mobile was obvious."